**We run Claude Opus 4.7 across several clouds and I'm building a lookup table. Does every provider need its own model name?**

Only Amazon Bedrock differs. Five platforms share the plain ID `claude-opus-4-7`, while Bedrock has two prefixed forms: `anthropic.claude-opus-4-7` on Amazon Bedrock and `global.anthropic.claude-opus-4-7` on Amazon Bedrock (bedrock-runtime). The full mapping for Claude Opus 4.7 is:

```text
Claude API                                         claude-opus-4-7
Claude Models on Google Cloud (Google managed)     claude-opus-4-7
Claude Models on Google Cloud (Anthropic managed)  claude-opus-4-7
Microsoft Foundry                                  claude-opus-4-7
Claude Platform on AWS                             claude-opus-4-7
Amazon Bedrock                                     anthropic.claude-opus-4-7
Amazon Bedrock (bedrock-runtime)                   global.anthropic.claude-opus-4-7
```

Watch the AWS entries in particular. Claude Platform on AWS takes the unprefixed ID, so your table should not treat it the same as Amazon Bedrock.